**`MultiModalLLMCompletionProgram`**

`MultiModalLLMCompletionProgram` is LlamaIndex's multi-modal Pydantic program, imported from `llama_index.core.program`. It generates structured output from an image. The Claude Cookbook notebook "Multi-modal" (March 2024, Python) combines it with `AnthropicMultiModal`, LlamaIndex's class for sending images to Claude, to parse stock trades from `ark_email_sample.png` into a Pydantic class named `TickerList`.

```python
from llama_index.core.program import MultiModalLLMCompletionProgram

llm_program = MultiModalLLMCompletionProgram.from_defaults(
    output_cls=TickerList,
    image_documents=image_documents,
    prompt_template_str=prompt_template_str,
    multi_modal_llm=anthropic_mm_llm,
    verbose=True,
)
response = llm_program()
```